`error.details.error_code` is the field in the response body where Delete Bundle Domain, the beta Claude API method that deletes a Claude Tag Bundle Domain, reports its specific error code. Values such as `domain_read_only` (HTTP 400) or `api_key_scope_missing` (HTTP 403) appear there. Like any method, it can also return the general HTTP errors of the Claude API.